**Can Claude Fable 5 maintain its own skills, or will it make a mess of them?**

Claude Fable 5 does a good job of updating skills as it works. It revises them based on what it learns from the current task, so a lesson picked up partway through a job can be written into the skill during that job.

This helps if your skills date from earlier models. Those are often too prescriptive for Claude Fable 5 and can degrade output quality, so they need refactoring anyway. Review them yourself and consider removing older instructions where the default performance is better, then let Claude Fable 5 update what remains as its tasks teach it more.